To keep replies brief, a greeting card app halts generation whenever Claude writes `###`. After the developer moves to schema-shaped JSON with `claude-opus-5-6`, the question is whether that halt marker still behaves the same way.

On the Claude API the marker is a stop sequence, and the JSON comes from structured outputs. The two interact through the schema. A stop sequence ends the JSON early only at a spot where the schema permits that text. Inside the card's `verse` string, `###` is permitted, so it could cut the JSON off mid-poem. Anywhere else, such as between two properties, the text counts as output that doesn't match the schema.

The app should parse only when `stop_reason` is `end_turn`, because other stop reasons can come with non-matching output. It's also worth reconsidering a marker that verses might contain.